An application built on the Python Agent SDK can show a live status line while a background task, such as a subagent, is still running. The updates arrive periodically as `TaskProgressMessage` objects, a `SystemMessage` subclass. Each one identifies the work with `task_id`, `uuid`, and `session_id`, gives the current status in `description`, and carries a `TaskUsage` in `usage`. The name of the most recently used tool is in `last_tool_name`, which, like `tool_use_id`, can be `None`.

```python
if isinstance(message, TaskProgressMessage):
    print(message.task_id, message.description, message.last_tool_name)
```